No output, no charge: that became the rule for refused requests on the Claude API on June 2, 2026. Two things had to be true for a request to go unbilled. The request had to be refused, and Claude had to have produced no output for it. Cost-tracking code could recognize the first condition from the response, which carried `stop_reason: "refusal"`.